Finding problems in how Anthropic's sales organization operates, and fixing them with Claude-powered solutions, is the sole focus of one role at the company. Its output has included tools for generating follow-up emails from meeting transcripts, researching customers ahead of calls and automating customer communications. According to Anthropic's June 5, 2026 article, the role is product manager of the go-to-market (GTM) team, held by former account executive Jared Sires, who moved into it after creating the email-drafting tool CLAFTS (Claude Drafts).